**Preparing to answer auditors' questions about policies**

During an audit walkthrough, a person may be asked about any company policy and benefits from a quick reference. A single page can serve: for every policy it lists the policy's coverage, the date it was last updated, and the 2-3 key requirements the person should be able to explain. Claude Cowork, working in the Claude desktop app, can produce this reference document by reading every policy in the policies folder.